**inventory-planner: what each sales rate is for**

In the inventory-planner skill of Anthropic's Small Business plugin, the 7-day and 28-day sales rates (units sold per day over each window) do different jobs, and both are named on every line. The higher of the two says when an item runs out. The 28-day rate says how much to buy. The skill keeps the roles separate because, in its words, "Sizing a 60-day order off a one-week spike is how cash ends up in a pallet."